**Current page or full list: getting items from a PHP list call**

Printing every Claude model ID and showing only the first batch of results are different jobs in the Claude API PHP SDK. Neither is done by running `foreach` over the value a list call returns, since that value is a page and the loop would hand back pages instead of items. For the complete set, call `pagingEachItem()`; for just the page in hand, call `getItems()`.

```php
$page = $client->models->list();

$currentPageOnly = $page->getItems();

foreach ($page->pagingEachItem() as $model) {
    echo $model->id, "\n";
}
```